Printing the workflow is something a Claude Managed Agents (beta) agent does on request. The workflow is the program it wrote to run many agents for your task. Two conditions come first: the run has ended, and the session is `idle`. Then send a `user.message` that asks for the exact text and rules out a new run:

```text
Print the workflow that you started the run with, word for word, in one code block. Do not start another run.
```